**Storing a conversation so that it can resume with its reasoning**

An application that saves Claude Fable 5.2 chats for later should record which account produced each one. Resuming through an account that is neither the original nor linked to it causes the API to drop the saved reasoning. The storage layer should also avoid filtering or rewriting that content, even where a block is empty, because each turn has to send it back unmodified. The content in question is the model's `thinking` blocks.